A new regulation or guidance document can be compared with a team's current policy and practice, with a remediation plan as the result. A vendor's AI agreement can likewise be checked against the governance positions that the team holds. The AI Governance Plugin (`ai-governance-legal`) in Anthropic's claude-for-legal GitHub repository gives each job its own command, `reg-gap-analysis` for regulations and `vendor-ai-review` for agreements:

```
/ai-governance-legal:reg-gap-analysis [regulation]
/ai-governance-legal:vendor-ai-review openai-terms.pdf
```